**Answer the response or drop it**

With async tools on the Claude Messages API, a non-paused response that leaves a server tool or MCP connector call unfinished is either answered or discarded. Answering means one `user` message covering its `tool_use` blocks, which may include running first results and late results from earlier async calls; a call to the wait tool shouldn't be held. That path is for `stop_reason` `tool_use`. Discarding means keeping the response out of `messages`, which is the rule for `max_tokens` and other values apart from `pause_turn`.